**Where to take an MCP security concern first**

Someone who has spotted a threat to the Model Context Protocol (MCP), drafted a proposal with security implications, or has a question about disclosure needs a place to begin. In the MCP community, one Interest Group is meant to be that first stop: it checks what comes in and passes validated work to whichever Working Group or SEP (MCP proposal) owns it. That group is the MCP Security Interest Group, shortened to Security IG.